The `failed` result on `span.outcome_evaluation_end` is reserved, in Claude Managed Agents (beta), for cases where the rubric does not apply to the deliverables. The rubric is the markdown list of criteria that the grader scores. One cause is an outcome whose description and rubric contradict each other. After this result the session transitions to `idle`, whereas `needs_revision` would have started another iteration cycle.